If you want a Claude Code plugin to follow you into any project you open on your computer, the entry belongs in the `enabledPlugins` setting of `~/.claude/settings.json`, which is where an install at user scope puts it. Wanting the plugin just for yourself in a single repository is a different case: that entry goes in `.claude/settings.local.json`, and the install option that writes it there is called local scope.